**Three ways to ask for an email address: comparing skills in Email List Growth - Automations.app**

The Claude marketplace plugin Email List Growth - Automations.app covers, by its listing's account, email list building, lead generation, signup popups, triggers, audience targeting, content gates, embedded signup forms, lead magnets, ebooks and landing pages. Three of its skills each address a different place where a signup can happen.

| Skill | What it works on | What it does |
|---|---|---|
| `content-gate-popups` | A resource, video or bonus page | Plans and sets up email capture content gate popups and content lockers |
| `content-upgrades-and-newsletter-growth` | Search traffic, blog posts, YouTube descriptions, resource hubs and evergreen content | Grows the list with relevant content upgrades and signup placements |
| `email-signup-landing-pages` | A newsletter, waitlist, resource, course or campaign | Drafts a signup landing page with copy, layout, thank-you page and measurement |

The first skill deals with locked material. A content gate or locker holds something back until a visitor submits an email address, so `content-gate-popups` includes deciding what stays public and what unlocks after submission.

The second skill starts from traffic sources and published content. A content upgrade is an extra item tied to the piece a visitor is reading or watching, and `content-upgrades-and-newsletter-growth` pairs relevant upgrades with places to sign up.

The third skill produces a page dedicated to the signup itself. Its draft extends past the form, since `email-signup-landing-pages` also covers the thank-you page and measurement.